**After I bump the budget on a paused Managed Agents session, I need to send a "please continue" user message to wake the agent up, right?**

No follow-up message is needed. When a Claude Managed Agents session has paused with the stop reason `budget_reached`, raising the cap is enough. Once `sessions.update` sets `max_list_cost` above the list cost the session has consumed, the session moves from `idle` back to `running` by itself and picks up the interrupted turn.

In the Python SDK, the whole recovery step is one call to `client.beta.sessions.update` with the session ID, a higher `budget` and `betas=["managed-agents-2026-04-01"]`. Budgets require that beta header and `anthropic>=0.121.0`. To confirm the resume, open the session's event stream and watch for a `session.status_running` event.